Getting retrieved text to an agent in Claude's Managed Agents as search results takes two steps. First, format every passage as a block with citations turned on, leaving none without the `citations` field:

```json
{
  "type": "search_result",
  "source": "https://example.com/setup",
  "title": "Setup Guide",
  "content": [{ "type": "text", "text": "Restart the device after installing." }],
  "citations": { "enabled": true }
}
```

Second, return those `search_result` blocks in a tool result, the only place where Managed Agents accepts them. The `user.custom_tool_result` event is an example of such a tool result. Note that the agent's `agent.message` events still arrive without citations.